`/mnt/memory` is the parent directory under which a Claude Managed Agents self-hosted worker (the SDK `EnvironmentWorker` in Python, TypeScript or Go) creates a folder for each memory store. If the user running the worker can't create directories there, the log shows `cannot create the memory store's folder` along with `the worker host must make this mount path writable`. Create the directory and give the worker user ownership of it:

```bash
mkdir -p /mnt/memory && chown <worker-user> /mnt/memory
```